# Decision guide: can this Organization API request be sent again?

A script that loses a response has to decide whether to resend the request. These three `POST` routes in the Claude API's beta Organization endpoints call for different decisions.

## Setting up a Slack channel for Claude Tag

```
POST /v1/organizations/claude_tag/slack_channels
```

This request can be repeated. It returns the channel with its identifier, and a channel that is already set up comes back as the existing channel, whether an earlier request, claude.ai, or Claude's first use in the channel set it up. If the answer is 404, look at the channel in Slack. Claude's Slack app confirms with Slack, before setup, that the channel is in the workspace, is not archived and is visible to the app, and a failed confirmation returns that status.

## Adding a value to a project tag key

```
POST /v1/organizations/apps/project_tag_keys/{project_tag_key_id}/values
```

Sending the same value again alters nothing, since a value already on the key's list is returned unchanged. Read `archived_at` in the response before relying on the value, because an archived value remains archived after the request.

## Regenerating a webhook signing secret

```
POST /v1/organizations/webhooks/{webhook_endpoint_id}/regenerate_signing_secret
```

Treat each call as a change. It replaces the organization webhook endpoint's signing secret, and the previous secret stops working immediately. The new secret appears only in the response to that call, so a script that lost the response no longer has a working secret, and a second call replaces the secret once more.